The owner of a small tutoring business already lets Claude look through her Stripe account for invoices that parents haven't paid. She assumes the same connection will let an assistant buy workbooks for her students.

These are two separate things. What she has is the Stripe connector, which lets Claude work in her Stripe account, for example to check for unpaid invoices. Paying for purchases is the job of Link, Stripe's digital wallet. The two are connected separately, and either one can be used without the other.

To buy the workbooks, she connects Link inside Claude Duet: she selects her avatar, selects the option to connect payments, chooses Link, signs in and approves access. Link works only in Claude Duet, a research preview for Pro and Max plans in the US, with a US payment method. For now it isn't available in Claude, Cowork, or Claude Code.